**Q: If I want a particular audio format from `@zoom/rtms`, I configure it before joining rather than after, right?**

Yes. The partner-built Zoom plugin's RTMS SDK Quickstart calls `client.setAudioParams({...})` first and `client.join(payload)` afterwards. Its example requests raw audio encoded with OPUS at 48kHz in stereo, as separate streams per participant, in 20ms chunks of 960 samples per frame:

```javascript
const client = new rtms.Client();

client.setAudioParams({
  contentType: 2,    // RAW_AUDIO
  codec: 4,          // OPUS (default)
  sampleRate: 3,     // 48kHz
  channel: 2,        // Stereo (only with OPUS)
  dataOpt: 2,        // AUDIO_MULTI_STREAMS (per-participant)
  duration: 20,      // 20ms chunks
  frameSize: 960     // Samples per frame
});

client.join(payload);
```

The first five fields are numeric codes for options, while `duration` is in milliseconds and `frameSize` counts samples.